A legal-tech developer builds a dashboard for contract reviews. She notices two things: the status light stays on "running" during stretches when no agent seems busy, and sometimes it flips to idle in the middle of a job. She suspects a bug.

Both behaviors are expected in Claude Managed Agents (beta, header `managed-agents-2026-04-01`) when the agent uses a workflow run. A workflow is a program the agent writes to run many agents and combine their results, and a run is one execution of it, with each agent in its own session thread. While a run is running, expect the session to stay `running`, even while none of its threads is working. The session goes `idle` with stop reason `requires_action` when no thread is working and a thread waits on your client. Her dashboard should label that idle "waiting on us" and answer the pending call.